**Installing a new ECDSA key on servers used with Claude Desktop SSH**

Every server that you reach with a DSA key needs the new ECDSA key added, and the method depends on the server's operating system. On a Windows server, copy the line from `id_ecdsa.pub` into the account's `authorized_keys` file. Linux and macOS servers take the command below, run from PowerShell on a Windows computer. Its `<host>` is the **SSH host** value of the Claude Desktop connection, preceded by `-p <port>` if an **SSH port** value is set.

```powershell
cat ~/.ssh/id_ecdsa.pub | ssh -o PubkeyAcceptedKeyTypes=+ssh-dss <host> "(echo; cat) >> .ssh/authorized_keys"
```